The clinical-trial-protocol-skill in anthropics/life-sciences, which drafts clinical trial protocols for medical devices or drugs, lists an FDA Pre-Submission meeting among the items it marks as required before proceeding with a clinical study. The form of the meeting depends on the type of intervention. According to the skill, medical devices go through a Q-Submission, and drugs go through a Pre-IND meeting.